Dmitri runs a writing assistant that streams Claude's replies to users. His error handling watches for HTTP status 529, a check that he wrote before switching to streaming. Some streamed replies now fail without that check firing.

The Claude API can report this condition differently when streaming. According to the evaluation set of the Claude Cookbook guide "Retrieval augmented generation" (July 2, 2024, written for Claude 3-era models), a streaming response may send an `overloaded_error` event during periods of high usage. That event corresponds to HTTP status 529 in a non-streaming context, where the full response comes back at once. Dmitri should inspect the events that his stream reader receives and treat `overloaded_error` as the counterpart of the 529 status that his earlier code already handled.